**My manager just said "use Claude through AWS." I'm new to this. Does the route matter for preserved thinking?**

It matters, because there are three AWS routes and their listings differ. Preserved thinking determines which thinking blocks from earlier turns Claude can use when you send them back.

| Route | Models | APIs listed |
| --- | --- | --- |
| Amazon Bedrock | 4 | Messages API |
| Amazon Bedrock (bedrock-runtime) | 9 | Messages API |
| Claude Platform on AWS | 7 | Messages API, Managed Agents |

Amazon Bedrock (bedrock-runtime) has the widest model list of the three. Claude Platform on AWS is the only one of them that lists preserved thinking for Managed Agents.